**We use Claude's Token counting endpoint as a validation gate: if an image counts, we queue it for inference. Safe assumption?**

No, a passing count is not a guarantee. The Token counting endpoint works out an estimate of an image's token cost from its dimensions and does not fully process the image. Getting a number back therefore says nothing conclusive about whether that image is inside the request limits of the Messages API.

The same image can be counted without complaint and then be refused when you send it in a Messages request. Keep the count as a cost estimate, and make sure your queue worker still handles a rejection at send time.